**Q: I used `peek()` with `MessageAccumulator` for blocking Claude streams in Java. Now that I've gone async, where does the accumulator go?**

It moves into the `subscribe()` callback. `MessageAccumulator` is the Anthropic Java SDK helper that assembles a `Message` from streaming events, and you can chain directly on `accumulate(event)` to pull out and print the text deltas (incremental pieces of text). Wait for the stream with `onCompleteFuture().join()`, then read `message()`.

```java
MessageAccumulator messageAccumulator = MessageAccumulator.create();

client.async().messages()
    .createStreaming(createParams)
    .subscribe(event -> messageAccumulator.accumulate(event).contentBlockDelta().stream()
        .flatMap(deltaEvent -> deltaEvent.delta().text().stream())
        .forEach(textDelta -> IO.print(textDelta.text())))
    .onCompleteFuture()
    .join();

Message message = messageAccumulator.message();
```

The variables are an `AnthropicClient` (`client`) and a `MessageCreateParams` (`createParams`). `IO.print` assumes JDK 25.